**My Claude agent has a calculator tool and a document search tool. Which output is worth marking for caching?**

The document search output is the stronger candidate. With the beta tool runner in Anthropic's SDKs, adding `cache_control` to a tool result enables prompt caching for it, and this is particularly useful when a tool returns a large amount of data that you want cached for subsequent API calls. Search results full of document text match that description, while a short sum does not.

In the Python, TypeScript, PHP and Ruby SDKs the marker's type is `ephemeral`, written in Python as `{"type": "ephemeral"}`. How you attach it varies by language. The C# runner currently doesn't support modifying tool results before they're appended, and Go and Java accept the marker only on inner content blocks.